**A `claude_file_` ID inside `generated_files`: bad data?**

*I was sure everything in `generated_files` started with `claude_gen_file_`. My validator just rejected a Compliance API response.*

The data is valid, and the validator should be relaxed. On a message from Get chat messages for Claude Enterprise chats, `generated_files` can hold IDs of both forms side by side:

```json
"generated_files": [
  {"id": "claude_gen_file_01TbR8wAcCeFhJkLnPqStUvX", "filename": "requirements_summary.csv"},
  {"id": "claude_file_01Qm7RzKdTgWnYbVx3HcLpE5", "filename": "requirements_tracker.xlsx"}
]
```

(Other fields are trimmed here.) When you download content or get metadata, treat IDs as opaque strings. Pick the endpoint according to where the ID came from, not how it starts, so both entries above go to the endpoint for `generated_files`. The prefix matters in one case only: deleting files that Claude gave a user.